**Q: I'm building a change log for our agent's memory. Does it have a blind spot for entries the agent has since removed?**

Removed entries are covered. In Claude Managed Agents memory stores (beta), a memory version is the immutable record written for each change to a memory, and versions are owned by the memory store, not by the individual memory. Deleting a memory therefore leaves its versions where they are, and the audit trail includes memories that no longer exist. Your change log can list version history at the store level and see activity on both live and deleted memories.

The limit is time. A version is kept for 30 days after it's written, and past versions might be deleted once that period is over.